**Provider moved their MCP endpoint. Is my Claude connector now dead?**

*I assumed that once a provider changes the URL behind its Connectors Directory listing, my old connector breaks and I get signed out. True?*

No, that assumption is mistaken. A connector you added from the Claude Connectors Directory before the provider changed its endpoint URL keeps working. It continues to use the endpoint (the MCP server address) that it was installed with, and your authentication with the service is unaffected. What does change is how things are displayed: Claude labels your connector as custom, and the directory listing shows as not installed. You authenticate again if you choose to move to the new endpoint, which you do by removing the connector and re-adding it from the directory.